# Worked example: checking a session's work item on Google Cloud

A developer uses Claude Models on Google Cloud (Anthropic managed) with a self-hosted environment and has just created a session. Creating a session queues a work item, which is a unit of work for that environment. The other trigger is a new message sent to a long-dormant session. The environment worker polls for work and runs it in a self-hosted sandbox. The developer has the item's ID and wants to see its details, so they call the beta Get Work Item endpoint.

```bash
curl https://claude.googleapis.com/v1/projects/$ANTHROPIC_GOOGLE_CLOUD_PROJECT/locations/global/workspaces/$ANTHROPIC_GOOGLE_CLOUD_WORKSPACE_ID/invoke/v1/environments/$ENVIRONMENT_ID/work/$WORK_ID \
    -H 'anthropic-version: 2026-10-21' \
    -H 'anthropic-beta: managed-agents-2026-04-01' \
    -H "Authorization: Bearer $(gcloud auth application-default print-access-token)"
```

The URL on `claude.googleapis.com` names the project, the `global` location and the workspace, followed by `invoke` and the environment and work path. The bearer token is the output of `gcloud auth application-default print-access-token`.

A 200 response gives the developer these fields to read, listed with the values from Anthropic's example response:

| Fields | Example content |
|---|---|
| `id`, `environment_id`, `secret` | placeholder strings |
| `type` | `"work"` |
| `state` | `"queued"` |
| `data` | an object with an `id` and `"type": "session"` |
| `metadata` | key-value pairs such as `"foo": "string"` |

For the item's lifecycle, the developer turns to six more fields in the same object. `created_at`, `acknowledged_at` and `started_at` appear alongside `latest_heartbeat_at`, `stop_requested_at` and `stopped_at`.